**Can a conversation be too big for a message thread?**

*I thought threads were built for long agent runs. Our largest session gets a 404 on every continue request, even straight after we rebuild it.*

Message threads (beta on the Claude API) help most in long agent loops, but the API might be unable to store some conversations, and a very large one is an example. A continue request that still returns 404 right after a replay, where you resent everything in a new create request, points to this. Send that conversation without the `thread` parameter.

The SDK thread helper makes this switch when you create it with `unsupported_request_behavior` set to `continue_unthreaded` (the Python spelling; names vary by SDK language). Without that setting, the helper replays on every turn.